A developer writing a terminal log-analysis assistant in Rust wants to stop resending a long session on every question. A colleague's Python version does it with one convenient object, but nothing similar turns up in the Rust SDK.

That object is the helper for message threads, a beta Claude Messages API feature that stores a conversation briefly on the server. The Rust SDK has the `thread` request parameter but no helper, so the Rust code does the helper's work itself:

- It puts the `message-threads-2026-08-12` beta header on every request.
- It sends the first request in full, with `"thread": {"type": "create"}`.
- It sends later requests with only new messages, without `system` or `tools`, plus `"thread": {"type": "continue", "previous_message_id": "<previous response id>"}`.
- It keeps the conversation and resends it in a new create request on `thread_not_found`.